Byte for byte, the earlier part of each request from a video-editing agent matches the one before it. Even so, the Claude API reports `cache_creation_input_tokens` near the full conversation size every time. The agent's turns are long, each adding dozens of separate entries as it trims and reorders clips.

Prompt caching has a 20-block lookback window for finding the previous cache entry. A single turn that appends more than 20 positions pushes that entry out of the window, so every request rewrites the whole conversation despite byte-identical payloads. Payload diffs and cache diagnostics show nothing for this cause.

The developer counts positions per turn instead. Parallel tool-call runs collapse to one position: consecutive `tool_use` runs count once, as do `tool_result` runs. Turns over the limit call for explicit breakpoints, meaning `cache_control` markers on content blocks, rather than automatic caching through the top-level field.